**Q: Does registration order matter for Claude's refusal fallback middleware? My logging middleware sees the first request but never the retries.**

Order matters. When the beta client-side refusal fallback middleware retries a refused request, that retry travels only through middleware registered after it. Anything registered earlier is skipped for the retry, which explains your logs. Register the logger after the refusal fallback middleware if you want it to see each retry.

Placement also matters when you reach Claude through a cloud platform, because the platform's client rewrites the request. Register the refusal fallback middleware on the client, so that it receives the request before that rewriting takes place.